**Inline scripts in SSH and WSL previews**

HTML previews in SSH and WSL (Windows Subsystem for Linux) sessions began running the page's inline scripts on 2026-11-05, with Claude Desktop v4.23118.0 in third-party deployments. Administrators who preferred scripts off could set `disableBrowserExternalNavigation` in Claude Code's managed settings, accepting that the Browser pane would then reach only localhost. A newly created settings file also needed the following, so that Desktop's policy stayed in force:

```
parentSettingsBehavior: "merge"
```